**One action opens the list and can expose ZDR too widely**

The step that gives your company Anthropic's eligibility list is also the step that, taken prematurely, can extend zero data retention (ZDR) to customers who don't qualify for it. On the models that Claude Platform's end-customer eligibility check covers, those customers must stay on standard data retention, so learn how to separate eligible traffic from other traffic beforehand. That step is accepting the **Platform Zero Data Retention terms**.